Kofi is adding a tool to the Anthropic Python SDK and finds that the logic he needs will also be used by two other tools. His first draft tucks it into a private class at the top of his own tool's file.

The CLAUDE.md guide in anthropics/anthropic-sdk-python would have him change two things.

First, code used by several tools goes in a shared module, such as `lib/tools/_files.py`, and not in a private class inside one tool's file. Kofi moves the logic out, and each tool imports it from the shared module.

Second, a file is ordered by importance. The classes that a reader came for go at the top, and small internal helpers go at the bottom. His tool's main class should open the file, with any remaining small helpers placed after it.